**Who executes custom tools in Claude Managed Agents?**

*I thought "managed" meant the platform runs my custom tools for me. Mine never fires.*

A custom tool runs in your own code. The session emits an `AgentCustomToolUse` event, and when its `evaluated_permission` is `Allow`, your client executes the tool immediately using `call.name` and `call.input`, which is a `serde_json::Value`. Send the output string back with `user_custom_tool_result`. In the Rust SDK, where Managed Agents is a beta feature:

```rust
use anthropic::types::beta::sessions::events::{
    BetaManagedAgentsAgentEvaluatedPermission as Permission,
    BetaManagedAgentsEventParams as UserEvent,
    BetaManagedAgentsStreamSessionEvents as Event, EventSendParams,
};

match event {
    Event::AgentCustomToolUse(call) if call.evaluated_permission == Some(Permission::Allow) => {
        let output: String = run_custom_tool(&call.name, &call.input);
        let reply = UserEvent::user_custom_tool_result(&call.id, output);
        events.send(EventSendParams::builder().session_id(&session.id).events([reply]).build()).await?;
    }
    _ => {} // Ask, Deny and already-answered calls need their own handling
}
```

You supply `run_custom_tool`, and `events` is `client.beta().sessions().events()`.